For a moment during some forced replacements, an old and a new service account would both exist unarchived, and a shared name isn't allowed between them. The Anthropic Terraform provider meets this clash when an `anthropic_service_account` uses `create_before_destroy`, which has Terraform create the replacement before archiving the original. Keeping the name makes the creation of the new account fail. Change the `name` argument in the apply that performs the replacement to avoid the error.